**From mounted code to pushed branch: the two GitHub pieces in Claude Managed Agents**

Claude Managed Agents reaches GitHub through two separate pieces of configuration, one on the session and one on the agent.

The first piece is the mount. A session's `resources` array (`Resources` in C# and Go) names the repositories to clone into the session sandbox. The array is not limited to one repository: each additional `github_repository` entry mounts another, so a single agent can work on related codebases in the same session.

The second piece is the GitHub MCP server, declared in the agent definition with the URL `https://api.githubcopilot.com/mcp/` and enabled through an `mcp_toolset` tool. This connection is the route for pull requests. With it in place, the agent can create a branch, commit its changes and push them.

Once both pieces exist, the developer describes the job in ordinary language. The request travels as a `user.message` event, which carries the user's text into the session. In the Python SDK:

```python
client.beta.sessions.events.send(
    session.id,
    events=[
        {
            "type": "user.message",
            "content": [
                {
                    "type": "text",
                    "text": "Fix the type error in src/utils.ts, commit it to a new branch, and push it.",
                },
            ],
        },
    ],
)
```

The event holds no Git commands. Its `content` is a text block that states the fix, the new branch and the push. The session event stream lets the developer follow and steer the agent while it opens the pull request.

All of this is offered in beta on three platforms: the Claude API, Claude Platform on AWS, and Claude Models on Google Cloud (Anthropic managed).